Sam is a freelance data analyst who belongs to two clients' Claude Enterprise organizations. One client told him he would need to sign in every 28 days, yet he is asked every week. He suspects a browser problem.

The cause is the other client's setting. Both organizations use Shortened session length, which lets an organization set a maximum session length for its users, and the second one chose 7 days. When a user belongs to multiple organizations with different session durations, the shortest duration applies. A single session is used across all of Sam's organizations, so the most restrictive setting takes precedence.

With one organization at a 7-day limit and another at a 28-day limit, his sessions expire after seven days. Each time that happens, he is directed to sign in again.